In self-hosted Claude Managed Agents, shell and file tools are kept apart from the program that drives the agent. That program answers API requests, advances the agent loop, keeps agent and session records along with session history, and contacts the inference provider each time a model response is needed. It does not execute the agent's shell or file tools at any point. Its name is `cma-server`.